A developer at a market-research firm lets Claude read web pages for analysts. Some very large pages fail, and his code only detects this by matching text in the error. He also runs the same workflow in Managed Agents and wants matching settings in both places.

The web fetch tool gained support for this across three releases of the Anthropic C# SDK. Version 12.47.0 (2026-09-10) added the `content_too_large` error code for the `web_fetch` tool, which he can check in place of text matching. Version 12.48.0 (2026-09-15) added `url_sources` to the web fetch tool. The Managed Agents `web_fetch` tool config received `url_sources` later, in version 12.54.0 (2026-10-07). To have `url_sources` on both the web fetch tool and the Managed Agents config, he needs 12.54.0.